**Can Support reissue last month's Claude Team plan invoice with our new address?**

*We moved offices, and most of our vendors just send a corrected copy when we ask.*

No. On a Claude Team plan purchased directly on the web, an invoice can't be edited, corrected or reissued once it has been issued. It carries the name and address that were on your organization's payment method at the time.

What you can fix is everything going forward. An owner can update the billing details in Organization settings > Billing, and the new details will appear on your next invoice and the ones after it. Last month's invoice will continue to show the old address.